**My `sk-ant-oat01-...` environment key fails against the AWS endpoint. Is self-hosting Managed Agents unsupported on Claude Platform on AWS?**

Self-hosted environments are supported on Claude Platform on AWS; the credential is the problem. Environment keys generated in the Console don't work against the AWS endpoint. The worker, meaning the process on your infrastructure that polls the work queue and executes tools, has two valid ways to authenticate there: AWS IAM with SigV4 signing, or an API key generated in the AWS Console. It also needs permission, so attach the `AnthropicSelfHostedEnvironmentAccess` managed policy to the principal that the worker runs as.